During a code review at a cruise line on Claude Enterprise, a teammate comments "isn't this legacy?" on a reporting service that fetches active-user summaries and also calls `user_cost_report`. The author worries that the entire service needs replacing.

Only part of the Claude Enterprise Analytics API is legacy. The label applies to four cost and usage report endpoints under `/v1/organizations/analytics/`:

- `usage_report`
- `cost_report`
- `user_usage_report`
- `user_cost_report`

All four remain supported, so the existing `user_cost_report` call can stay for now. New integrations should use the Usage and Cost Analytics API, and an existing integration can be migrated to it. The service's Analytics API key, with its `read:analytics` scope, also works with that API.

The other Claude Enterprise Analytics API endpoints are not legacy, which means the code that fetches activity summaries is unaffected.